**What defaults are baked into the change commands for a Claude Enterprise MCP tunnel? I'd like to know what to adapt.**

These conventions hold unless a particular step says otherwise. Helm commands assume a values file called `values.yaml` and the name `mcp-tunnel`. Docker Compose commands run in the install's deployment directory.

If your install has another install name, put it wherever `mcp-tunnel` appears, in every step and command, including on linked pages. For an install named `tunnel-east`, the rollout check becomes:

```bash
kubectl -n tunnel-east rollout status deployment/tunnel-east
```

If you deploy with Argo CD or `kubectl apply`, which includes Kustomize, follow your tool's own instructions where they exist and use the Helm instructions wherever your tool has none.